To be sure budget caps carried over after Standard and Premium seats flipped to usage-based Claude Enterprise seats, an admin opens Organization settings → Usage and looks at both org-level and individual caps. The seat total is confirmed under Organization settings → Billing, while a sample of user assignments is inspected under Organization settings → Members. Where SCIM group mappings are on, groups should point to the new seat type. These are the checks recommended after the Claude Enterprise seat migration.